**Q: I assumed our token budget counts only the main conversation. Are subagents and stopped responses free in Code sessions?**

They count on current versions. In Claude Desktop on 3P, `inferenceMaxTokensPerWindow` sets a token budget that is shared across chats, tasks, and Code sessions. These tokens also count toward it:

* **Claude Desktop 5.1231.0 or later**: tokens from subagents and from conversation compaction.
* **Claude Desktop 6.6395.0 or later**: tokens from Claude Code's built-in safety check in **Auto mode**, and tokens from responses that users stop partway.

On 6.6395.0 or later, a Code session that uses subagents in **Auto mode** therefore spends budget on the subagents and on the safety check too.